Scheduled campaigns that span several locations and keywords can be managed from Claude with eight tools. For reports there are `getLocalFalconCampaignReport` and `listLocalFalconCampaignReports`; for the campaigns themselves there are `createLocalFalconCampaign`, `runLocalFalconCampaign`, `updateLocalFalconCampaign`, `pauseLocalFalconCampaign`, `resumeLocalFalconCampaign`, and `reactivateLocalFalconCampaign`. All eight belong to the Local Falcon MCP server, the Claude marketplace plugin for the Local Falcon AI Visibility and local SEO platform.